Searching the quickstart's `docker-compose.yaml` for the tunnel token's value turns up nothing, because the file never holds it. With MCP tunnels on Claude Platform, a research preview for connecting Claude to private MCP servers, the value lives in the shell: a Bash user sets it with `export`, and a PowerShell user assigns it through `$env:`. The `cloudflared` service then has a bare variable name, with no value beside it, under `environment`, and that name is `TUNNEL_TOKEN`.